Staying inside the editor while creating a feature flag, setting its targeting, running a rollout, designing an experiment, auditing dependencies or cleaning up stale flags is the purpose that one Claude marketplace plugin states for itself. Its listing says a user gives natural-language commands, and the plugin's skills work through a direct connection to the GrowthBook REST API. That plugin is GrowthBook Skills.